`disableAutoUpdates` blocks Claude Desktop on 3P (third-party deployments) from fetching updates, so administrators install new versions themselves. If a newer version is installed while Claude is open, the app shows a restart notice in the sidebar. To make Claude restart by itself when nobody acts on it, use `installedUpdateEnforcementEnabled`. On Windows the notice covers installs from the MSIX package only, not the Microsoft Store version or the .exe installer, and switching to the newer version may end the tasks of other users signed in on that device.